A Ruby application that needs one Claude API call to give up quickly can shorten the wait for that call alone. Non-streaming requests in the Anthropic Ruby SDK have a default limit of 10 minutes, and a per-request value in seconds replaces it:

```ruby
anthropic = Anthropic::Client.new
anthropic.messages.create(
  max_tokens: 1024,
  messages: [{role: "user", content: "Suggest a title for my blog post."}],
  model: Anthropic::Model::CLAUDE_OPUS_5_6,
  request_options: {timeout: 5}
)
```

When every call should share a different limit, the value goes on the client instead, as in `Anthropic::Client.new(timeout: 20)` for 20 seconds. In both places the option is named `timeout`.